**Client-side checks for the `limits` array**

*I'm adding validation before our tool updates Claude workspace rate limits. When nothing has changed it sends `"limits": []`. Is that OK, and what else should I check?*

Skip the call in that case, because the Rate Limits API expects at least one `{type, value}` entry. Check two more things:

- No limiter type (such as `requests_per_minute`) appears twice.
- Every `value` is an integer of zero or more, or `null`.

An integer stores a workspace override for that type, `null` removes the override, and any type missing from the array keeps its current value:

```json
{"limits": [
  {"type": "output_tokens_per_minute", "value": 200000},
  {"type": "requests_per_minute", "value": null}
]}
```

A single invalid entry fails the whole request with a 400 error, and nothing changes. These updates aren't available on Claude Platform on AWS.